A Go service that sends prompts to Claude on Amazon Bedrock's `bedrock-runtime` endpoint can rely on Anthropic's client SDK, which supports Bedrock. If the service also runs the example that lists available models, it needs AWS's Bedrock client as well, `github.com/aws/aws-sdk-go-v2/service/bedrock`. The Anthropic package itself lives at `github.com/anthropics/anthropic-sdk-go/bedrock` and is fetched like this:

```bash
go get github.com/anthropics/anthropic-sdk-go/bedrock
```